A team that serves Claude through Amazon Bedrock follows Bedrock-specific steps to put customers' safety data in a team-held or customer-held bucket, and a team on Claude Models on Google Cloud (Google managed) follows Google Cloud steps for platforms. Any remaining platform that permits the offering is handled through the cloud provider's account team. Two deployments share one route to Enterprise Frontier Safeguards (EFS) for customer traffic (beta): Claude Models on Google Cloud (Anthropic managed) and Claude Platform on AWS both use the steps titled "Setup on other platforms".